Claude Cowork at Airtree, a venture capital firm backing founders in Australia and New Zealand, is connected to most of the tools the team relies on day to day: Notion, Slack, Google Drive, Affinity, Gmail, Granola, Harmonic, Canva and Webflow. Partner Jackie Vullinghs said the biggest wins have come from making it easy to surface information that was previously siloed across those systems.